The monthly cloud cost report that Anders circulates as head of infrastructure gets polite acknowledgments and no follow-up. It lists which services went over trend, but readers cannot tell where an increase came from or whether it is theirs to handle.

When Claude Cowork writes a cost anomaly report, two inputs change that. In the prompt, ask for the likely cause and owning team of each anomaly, so every finding says where it came from and who to talk to about it. In the working folder's files, include who owns what, for example a tag-to-team mapping such as `tag-team-map.csv`.

Anders's prompt tells Claude to "trace each to the workload or change behind it" and to include "an owner and recommended action for every item." Because each anomaly has an owner, the report works as a to-do list instead of an FYI.